**What a cancellation carries in MCP**

A Model Context Protocol (MCP) client that cancels a request it issued earlier must say which request it means, and it may also say why. In version 2026-07-28 of the specification, the `notifications/cancelled` notification holds that information in its params: the mandatory `requestId` (typed `RequestId`), a `reason` string that can be omitted, and `_meta` metadata (typed `NotificationMetaObject`) that can also be omitted. The schema names this params shape `CancelledNotificationParams`.

```json
{
  "jsonrpc": "2.0",
  "method": "notifications/cancelled",
  "params": {
    "requestId": "123",
    "reason": "User requested cancellation"
  }
}
```